**Leftover page text that the next request needs**

A crop-advice agent for small farms has Claude read agricultural extension bulletins over multi-request conversations. Its developer set the Claude API web fetch tool to leave page content out of responses, still finds some full bulletins there, and is about to delete them by hand.

```json
{
  "type": "web_fetch_20260318",
  "name": "web_fetch",
  "response_inclusion": "excluded"
}
```

This is expected behavior. The `response_inclusion` parameter, which needs `web_fetch_20260318` or later, drops only those results that a completed code execution call consumed in the same response. Two kinds are always returned in full, whichever value is set:

- results of fetches that Claude called directly, not from code
- results from code execution calls that paused before completing

The API keeps these blocks so that the application can send them back in the next request, so the agent should preserve them rather than strip them.